Silencing Claude for all participants whenever a Slack guest is in a channel takes one setting in the Claude Tag API (beta, Claude Enterprise organizations only). An Update Slack Channel request can send this `settings` object:

```json
{"settings": {"guest_policy": {"type": "restrict"}}}
```

Sending `{"type": "allow"}` instead lets Claude answer, and claude.ai shows that choice as **Full access**. Channels shared through Slack Connect or across an Enterprise Grid can be subject to the guest restrictions even when no guest has joined. The silencing value of `guest_policy` appears in claude.ai as **Restrict**.